**Q: Claude tells me "Your profile is private. Making it public isn't available for your account." Did I just lose my username?**

You can still keep your username. That message means your plan or region may not support public profiles. Making a Claude profile public requires a Pro, Max, or Ultra plan and isn't available in all regions, while profiles and usernames themselves are in beta on Ultra plans. A different message you might meet is "Your photo can't be used on a public profile." That one concerns the picture, and the fix is to choose a different photo and try again.